`drop_block_probe.py` treats a `thinking_mismatch_allowed` entry as evidence of a transport problem. The script replays captured conversations against the Claude Messages API to measure preserved-thinking breaks, and it sets `prefix_mismatch_behavior` on every request under the beta header `thinking-binding-controls-2026-08-01`. A request with that field never gets this entry type in `input_transformations`, so the probe concludes that the field was stripped en route. It leaves the turn unevaluated and calls the run inconclusive. Separately, it marks with `WARN` any `reason` other than the three it knows.